**Q: Did my batch break? I created a Claude message batch a moment ago and `results_url` is `None`. I thought the link came back immediately.**

An empty `results_url` matches what a running batch looks like. In the example output of the Claude Cookbook's batch processing tutorial (October 8, 2024), which uses the Message Batches API through the Python SDK's beta methods, both `results_url` and `ended_at` were `None` as long as `processing_status` was `in_progress`. After the status became `ended`, `ended_at` held a timestamp and `results_url` held an address of this form:

```
https://api.anthropic.com/v1/messages/batches/{batch_id}/results
```

Fetch the batch again with `client.beta.messages.batches.retrieve(batch_id)`, where `client` is an `anthropic.Anthropic()` instance, and read the two fields once the status says `ended`.